**Auditing tool configs ahead of a move to `claude-fable-5-2`. Our agent has computer use plus an advisor model. Which settings need edits?**

Possibly both. For computer use, the earlier `computer_20251124` tool returns a 400 on Claude Fable 5.2 on every platform other than Amazon Bedrock. Replace it with `computer_toolset_20260801`.

For the advisor tool, look at which model advises the executor, the model doing the main work. A Claude Fable 5.2 executor accepts just two advisors: `claude-fable-5-2` and `claude-mythos-5-2`. Any other advisor in your config, Claude Fable 5.1 included, has to change. Since Claude Mythos 5.2 is limited to verified organizations, an unverified organization sets the advisor to `claude-fable-5-2`.